**Auto mode safety check messages on gateways, cloud providers and self-hosted runners**

Auto mode in Claude Code was improved in version 2.1.337, released December 4, 2026, for sessions on gateways, cloud providers and self-hosted runners. When auto mode's safety check was refused, or when it might be blocked, the user was told. The explanation came from Claude or from the session's error, and it also said who could fix the problem.